`ingest`, `read`, `maintenance`, `media-erasure`, `verify`, `transcripts` and `review` are the seven suffixes that follow `anthropic-efs-${RoleDigest}-` in the IAM role names created by the Amazon S3 CloudFormation template for a customer-held bucket under Enterprise Frontier Safeguards (EFS) on Claude Platform. `${RoleDigest}` is a value that the template substitutes. The published copy shows each role's full policy and is meant for review only: `o-xxxxxxxxxx` is a stand-in for Anthropic's AWS organization ID. The file that the customer actually runs comes from the **Connect storage** dialog box in the Claude Console.